A manufacturing engineer knows her shop runs 24 machines, and before checking any names she wants a fast way to tell whether the drawing was read completely. The Claude for Manufacturing daily-production-report skill has Claude state the count before anything else once it has read a floor plan: machines, unlabeled shapes and areas. The skill's example wording is *"I read 23 machines and 4 unlabeled shapes, in 5 areas."* With that line the user can say at a glance whether a machine was missed. If she saw 23 against her 24, the gap would come ahead of any review of individual matches, because a count that does not match what the plant expects is the first thing to check.